The restart command for the tunnel's proxy targets a single Compose service, `mcp-proxy`:

```bash
docker compose restart mcp-proxy
```

In the MCP tunnels quickstart for Claude Platform, a research preview feature that lets Claude reach private MCP servers, this command comes right after a route is added to `config/mcp-proxy.yaml`. A route is an entry under `routes`, such as `echo: http://hello-mcp:9000`, that pairs a name with an MCP server's address. The command names neither `cloudflared` nor the sample server `hello-mcp`.